Transcripts of Code sessions in Claude Desktop on third-party (3P) are not found in the app's application-data directory, because Claude Code keeps them in its own store at `~/.claude/projects/`. What the application-data directory does keep for each Code session is a record of the working folder, the settings, the title, and in some cases a short summary. Those records are in `claude-code-sessions/`.